The Zoom REST API Reference, at https://developers.zoom.us/docs/api/rest/reference/zoom-api/methods/, is the official documentation that the partner-built Zoom plugin for Claude points to for the most up-to-date information on the Zoom API. The plugin's OpenAPI reference, in the anthropics/knowledge-work-plugins repository, lists it together with the API Changelog at https://developers.zoom.us/changelog/, while marking Zoom's OpenAPI spec files as deprecated.